**Q: I've run ads for years, and my sense is that a paused campaign doesn't come back at full strength. Does the ad-manager skill account for that?**

It does, and its guidance agrees with you. The Change Playbook of the ad-manager skill in Anthropic's small-business plugin says that restarting a paused campaign is not free. According to the playbook, a restarted campaign re-enters the learning period and performs worse for several days. Claude is told to say so to the owner. Restarting is also one of the changes the playbook covers, and its general rule applies: because each change spends, stops or redirects the owner's money, making it requires a fresh yes from the owner.